A QA engineer wants regression tests for her marketplace's listing review system. Her tests keep flickering, because the final approve-or-reject step is a model call and the answer sometimes changes between runs.

The content moderation pipeline in the Claude Cookbook guide "Content policy enforcement with Claude" moves the decision into a rule engine that uses no model. Claude's work happens earlier: it compiles the written policy into JSON rules and extracts typed fields from each listing. The engine applies the compiled rules to the extracted fields and gives the same verdict for the same inputs. It also produces a per-assertion audit trail, where an assertion is a single check on a field, so she can see expected versus actual values. In the Python notebook the engine lives in `engine.py`:

```python
from engine import evaluate, validate_document
```